Thirty turns into a session, a garden-design assistant on Opus 5.5 learns that the plot is smaller than the user first said. The app goes back to turn two and overwrites the measurement. Trouble shows up on the next request, and then on each one after it, though the app made only that single change.

This pattern comes from preserved thinking, the Claude API check that ties each `thinking` block to the conversation that came before it. One edit to an earlier turn invalidates every thinking block after it, so changing turn two affects the blocks from there through turn thirty. The failure also repeats: the same stale block fails again on every later request that replays it. On Opus 5.5 the safe approach is append-only. The app leaves turn two untouched and adds the corrected measurement as new content at the end of the conversation.